Pointing a stalled cron job at a working environment is half of the repair in Claude Managed Agents (beta). When a scheduled deployment references an environment or vault that is archived, or a vault that can't be found, its trigger records a failed run and pauses the deployment. The owner can fix that resource or update the deployment so that it references a different one. After either choice the deployment still has to be unpaused, through `POST /v1/deployments/{deployment_id}/unpause` or `client.beta.deployments.unpause(id)`.